**Q: What details does the subpoena-triage skill pull out of the document?**

The subpoena-triage skill in Anthropic's litigation-legal plugin tells Claude to extract these key fields from a served subpoena:

- Issuing authority: which court, which agency, or counsel if civil
- Issuing party: who requested it, if civil
- Case or matter caption
- Document categories sought, as a numbered list
- Testimony topics for a deposition (Rule 30(b)(6) designations)
- Response or objection deadline, computed from the date served under the applicable rule
- Production date
- Geographic scope: custodians, locations and systems implicated
- Custodian of record: the person at the company who is the witness or signatory